**Q: Everyone in our industry knows our brand. Is that enough for the infringement triage to treat dilution as a solid claim?**

Probably not. The ip-legal `infringement-triage` skill in Anthropic's claude-for-legal repository applies the federal dilution statute, the TDRA (15 U.S.C. § 1125(c)), along with any applicable state statute. Its fame threshold requires the senior mark to be famous to the general consuming public, and it says a niche-famous mark is not enough. The skill cites *Starbucks Corp. v. Wolfe's Borough Coffee, Inc.*, 588 F.3d 97 (2d Cir. 2009) as a representative case. If your mark is not plainly famous nationally, Claude is instructed to flag dilution as a stretch.